A skills size several times bigger than your configured listing budget could appear in Claude Code before v2.1.196, because every description was counted in full. From v2.1.196 on, the figure reflects the listing of skill names and descriptions once the budget has trimmed it, which is the same amount the model is given. You find this figure by running `/context` and reading the row labeled Skills.